Spreadsheets, databases and LIMS imports need flat tables, while ASM JSON nests its measurements inside several layers of documents. To get a pandas DataFrame holding one row per measurement, the bio-research plugin's instrument-data-to-allotrope skill in anthropics/knowledge-work-plugins supplies Python code built on `json` and `pandas`. The caller passes in the already parsed JSON and names the ASM technique type, and `"cell-counting"` is used when none is given. The function that does this, shown in the skill's flattening guide, has this signature:

```python
def flatten_asm(asm_dict, technique="cell-counting"):
```